Bringing a new tool into a campaign built from an approved brief follows a fixed order in Anthropic's Small Business plugin: the connector directory is checked before anything else, Zapier is the route otherwise, and writing a connection by hand against a raw API is ruled out. The canva-creator skill attributes this sequence to `build-connector`, the skill Claude offers when an owner asks for a tool that isn't connected or listed.